`$entry->result->message` is where a succeeded Message Batch result holds its message in the Claude API PHP SDK, with `$entry` being one item from `resultsStream()`. The pattern is to test `$entry->result->type === 'succeeded'` first and read the message inside that branch. Properties of the message follow from there, for example `stopReason`.

```php
foreach ($client->messages->batches->resultsStream($batch->id) as $entry) {
    if ($entry->result->type === 'succeeded') {
        echo $entry->result->message->stopReason, "\n";
    }
}
```